**Q: I assumed every `Agent` tool result had an `agentId`, but TypeScript rejects it in one branch of my Agent SDK code, the one for tasks sent to the cloud. How do I identify those?**

Use `taskId`. In the TypeScript Agent SDK, a task that Claude Code dispatched to a cloud session returns the `"remote_launched"` variant of `AgentOutput`, and that variant has no `agentId`. It carries `taskId`, `sessionUrl`, `description`, `prompt` and `outputFile`, all required strings. `sessionUrl` links to the cloud session, and `taskId` identifies it.

```typescript
import type { AgentOutput } from "@anthropic-ai/claude-agent-sdk/sdk-tools";

function showRemote(result: AgentOutput) {
  if (result.status === "remote_launched") {
    console.log(result.taskId, result.sessionUrl);
  }
}
```